**Q: I'm new to DataRobot, and I assumed `datarobot-agent-assist` is the skill that helps me build a predictive model. Have I got that right?**

No. In the DataRobot Agent Skills plugin from the Claude marketplace, the description of `datarobot-agent-assist` explicitly says "an AI agent (not a predictive model)". The skill is meant for a user who wants to design, build, code, simulate, or deploy an AI agent to DataRobot.

Its description also lists trigger terms, meaning words whose mention signals that the skill should be used. They include `agent_spec.md`, `dr-assist`, `datarobot-agent-assist`, "dress rehearsal", and "swarm". A request about an agent that mentions `dr-assist` fits this skill, while a request to build a predictive model falls outside its stated purpose.